**I just made my first Claude API call with the code execution tool and the JSON is a lot busier than I expected. What am I looking at, and what's this `container` thing?**

You are seeing a record of the work Claude did in the sandbox. The response alternates between `server_tool_use` blocks, which hold the commands Claude ran, and the tool result blocks belonging to those commands. Claude's text comes after them.

Separately, the top level of the Messages API response carries a `container` object. It identifies the sandboxed container where the commands ran, and its `id` can be reused in later requests. In the Python SDK, `print(response.to_json())` on a response from a model such as `claude-opus-5-6` shows the whole structure.